Anyone building a timeline of a Claude Enterprise chat from the Compliance API should know which moment each timestamp marks. For a reply from Claude, the recorded time is the end of generation, not the start. For something the user wrote, it is the time of sending. Both moments appear under the same name, `created_at`, on the entries of the `chat_messages` array that Get chat messages returns.